**`docker compose ls -a` and per-project tunnel logs**

`docker compose ls -a` tells an engineer whether other projects come from a tunnel install's deployment directory. In a Claude Enterprise MCP tunnel compromise, the logs are first saved from that directory:

```bash
(umask 077; docker compose logs --timestamps > ~/tunnel-logs.txt)
```

For each additional project that the listing shows from the directory, the command is repeated with `-p <name>` placed before `logs`, and with a different output file name. The files can hold sensitive data, and the step is limited to 1 minute.